With just one or two systems connected, does /pre-meeting skip the subagents and read directly?

No. The `/pre-meeting` skill in Anthropic's Claude for Financial Advisors plugin dispatches one `claude-for-financial-advisors:source-extract` subagent per source however few systems are connected. Each is an Agent tool call:

```
Agent(claude-for-financial-advisors:source-extract)
```

All the calls go in a single message so they run concurrently. Each runs in the foreground with `run_in_background: false`, so every block comes back as its call's result within the same turn. The exception to sending them together is a source served by overlapping systems. Its read waits until the advisor answers the book-of-record question by naming which system is authoritative, and is dispatched then.